The manager of a small roofing company needs help with his calendar, but most of his GoHighLevel work happens elsewhere: invoices, deals and customer conversations. He wonders whether a scheduling add-on for Claude would leave all of that out of reach.

According to its listing in the Claude marketplace, the Appointment Booking for GoHighLevel plugin is broader than its name. The listing says: "You get all MakeBox tools for GoHighLevel, not only appointments". It puts the number at more than 700 actions, covering contacts, conversations, deals, workflows, invoices, emails, social posts, AI agents and more.

For these other areas the plugin includes a skill called `more-gohighlevel-tools`, which reads or changes parts of GoHighLevel other than appointments. His invoices and deals fall under that skill.